**The `argument-hint` field in Claude Code slash commands**

`argument-hint` is a YAML frontmatter field for a Claude Code slash command, which is a Markdown file holding a prompt that Claude executes when invoked. The command-development skill in Anthropic's plugin-dev plugin (repository anthropics/claude-plugins-official) describes it as a string with no default value. Its job is to document the arguments the command expects, for autocomplete.

```yaml
---
argument-hint: [pr-number] [priority] [assignee]
---
```

The skill credits the field with three benefits: users understand the command's arguments, the command is easier to discover, and its interface is documented.